A streaming chat built on the Claude API is being tuned to finish tasks faster, and one candidate does so while making users wait longer for the first text to appear. The owner never said how much extra delay there would be tolerable. In that case the delay before first output is held to today's level as a stated assumption. Latency optimization calls such a watched but non-primary measure a second wait.